**Managed Agents session thread `status`: what values do I need to handle?**

Four. The `status` field on a session thread object (`type: "session_thread"`) in the Claude API's beta Managed Agents sessions reports the thread's current execution status, and it is one of these strings:

- `"running"`
- `"idle"`
- `"rescheduling"`
- `"terminated"`

A thread is an execution thread within a session, and the field describes that one thread. If you are writing a switch statement over the object returned by the Archive Session Thread endpoint, cover these four cases. Archiving is recorded separately, in the `archived_at` field, which is null if the thread is not archived.